The monthly invoice on a sales-assisted Claude Enterprise plan collects the metered usage of every member and shows the organization's usage for the billing period. No credit balance exists on these plans, so nothing can be depleted. A heavy user doesn't block colleagues; that person's consumption simply raises the invoice amount. An organization that wants a ceiling on the bill should set spend limits, which are maximum spending amounts for a user or for the organization.